# Worked example: a keyboard user's day on Claude Code 2.1.268

A developer who works by keyboard uses Claude Code in both the terminal and VS Code, and has just moved to version 2.1.268.

She starts in the terminal and reopens an earlier conversation with `--resume`. It appears immediately, because this release no longer waits for SessionStart hooks before showing it. Her first message does not re-read the whole transcript either. The same improvement covers `--continue`.

Her session uses a model outside Claude 3.x, Opus 4.0–4.7, Sonnet 4.0–4.6 and Haiku 4.5. From 2.1.268 the task-tracking tools (TaskCreate, TaskGet, TaskUpdate, TaskList and TodoWrite) are offered only on those models, so they are absent. She sets the variable that enables them elsewhere:

```bash
export CLAUDE_CODE_ENABLE_TODO_TOOLS=1
```

Later she sees "Usage credits required for 1M context" and turns usage credits on. The updated message tells her that credits turned on mid-session take effect after restarting Claude Code, so she restarts.

In the afternoon she switches to the VS Code extension, which gained two features for keyboard and screen reader users. After a reply arrives, she runs "Claude Code: Focus last message", and keyboard focus moves to the newest message in the conversation. When a permission prompt offers an always-allow rule, she presses the Left and Right arrow keys to change where the rule is saved.